### Must I throw away the messages I already saved?

**Q:** I had stored a few hundred messages of a local session, newest first, when the Compliance API answered `transcript_page_read_limit_exceeded`. Now I'm rereading oldest first. I assume the IDs depend on sort order, so I should wipe my table first?

**A:** Keep your table. A message from `GET /v1/compliance/apps/sessions/local/{session_id}/messages` in Claude's Compliance API has the same `id` in either reading direction. When the oldest-first walk reaches messages that you saved earlier, recognize them by `id` and skip them. In Python, where `stored` is a dictionary keyed by `id` and `messages` holds one page's messages:

```python
for message in messages:
    stored.setdefault(message["id"], message)
```

What doesn't carry over is the `page` cursor, which is bound to the `order` it was issued for. Begin the new walk without it.